A pathology researcher uses a single-cell reference to estimate which cell types make up her spatial tissue data, and the estimates don't fit what she sees on the slide.

For poor deconvolution with DestVI, the troubleshooting guide in the scvi-tools skill of Anthropic's Bio-Research plugin points to the reference. First, count the genes that the reference (`adata_ref`) and the spatial data (`adata_spatial`) share; the guide says the number should be above 1000. Second, use a tissue-matched reference that contains all cell types expected in the spatial data. Third, check reference quality by counting the cells of each type in its `cell_type` column.

```python
common_genes = adata_ref.var_names.intersection(adata_spatial.var_names)
print(f"Common genes: {len(common_genes)}")  # Should be >1000

print(adata_ref.obs['cell_type'].value_counts())
```